**Claude Managed Agents and where development time goes**

Claude Managed Agents is Anthropic's suite of composable APIs for building and deploying production-grade agents, and it pairs an agent harness with production infrastructure. Anthropic's Applied AI team reports that this changes how customers spend their time. As teams share what they are building on Managed Agents, Applied AI sees the hours that once went to production infrastructure going to the things that differentiate their agents. It names two such things: managing context and tailoring the experience to users.